**Q: How do I write a Claude Code rule for just one command, one file, or one website instead of the whole tool?**

Add a specifier, which is the text in parentheses after the tool name. It narrows a Claude Code permission rule to specific uses of that tool:

- `Bash(npm run build)` matches the exact command `npm run build`.
- `Read(./.env)` matches reading the `.env` file in the current directory.
- `WebFetch(domain:example.com)` matches fetch requests to example.com.

Whether a match is permitted or blocked depends on the kind of rule you put it in. These settings pre-approve the build and the domain while blocking `Read` calls on the file:

```json
{
  "permissions": {
    "allow": ["Bash(npm run build)", "WebFetch(domain:example.com)"],
    "deny": ["Read(./.env)"]
  }
}
```